**An HTTP 400 means nothing changed, right? I tried ending all of one profile's Claude OAuth connections and got refused.**

Don't assume that here. The Claude Platform OAuth (beta) revocation endpoint returns `invalid_request` when you send a `user_profile_id` and that user profile has too many connections for one request. That refused request might still have ended some of the connections, so the profile can be left partly unlinked.

Finish the job one connection at a time. Send a revocation request for each remaining `connection_id`, the `ocon_` ID that the `authorization_code` grant returns for a billing connection. Each request carries exactly one target, so leave `user_profile_id` out of these calls.